A department chair wants to reuse a colleague's lesson in a shorter period and must decide what can change and how students will show their learning at the end. The last two parts of a social studies plan from the `k12-lesson-plan-creation` skill, included with Claude for Teachers, speak to both.

The exit ticket has students answer the lesson's supporting question with a claim plus one or two pieces of cited evidence, according to grade band. It is sized to the minutes remaining, is never a take-home essay, and comes with 2–3 success-criteria bullets. "If you adapt this lesson" then names the 2–3 parts the lesson depends on, each as a noun phrase with a one-sentence reason grounded in the standard. The central organizer or source-work structure is among them.